**Design note: what a two-part reference answer asks of a RAG system**

Retrieval augmented generation (RAG) systems are often tested by comparing a generated answer with a reference. In the Claude Cookbook RAG guide's recorded evaluation from July 2024, Claude 3.5 Sonnet did the comparing, and Claude 3 Haiku wrote the answers. The judge looked at substance. Different phrasing and extra detail were acceptable, while a contradiction of the reference or the omission of critical information was not. Two references with two parts each show the rule at work.

*AWS authentication.* The reference named two main ways to authenticate with AWS credentials. A developer can provide them directly, as an access key, a secret key and an optional session token. Alternatively, the developer can depend on the default AWS credential providers, namely environment variables or the `~/.aws/credentials` file. The generated answer covered both methods in slightly different words, and the judge marked it correct.

*Prompt leaks.* A prompt leak exposes information contained in a prompt. The reference listed two factors to weigh before protecting a Claude prompt against leaks: the risk of sensitive information getting out, and the impact on model performance from the complexity that protection adds. The generated answer elaborated on each factor with further examples. Because the trade-off it described was the same, it also passed.

*What the cases share.* One answer reworded the reference and the other expanded on it. Each kept both required parts, direct and default credentials in the first case, leak risk and performance impact in the second, and neither contradicted its reference.